**`supplier-quote-request`: handing an awarded bid to `quote-build`**

`supplier-quote-request` is a skill in Anthropic's Claude for Manufacturing plugin that ingests supplier bids, compares them, recommends one and records the buyer's decision. When a quote triggered the sourcing event, which the event marks as `triggered_by.kind: quote`, the awarded bid flows on to the `quote-build` skill as a sourced outside-processing line. The skill instructs Claude to emit that line beside the selection record, the record of who decided, when, and which bids were on screen. Claude is told to write the line in the shape that the cost buildup reads.